**I took over Claude's cloud browser to log in, and the site is asking for a one-time code. Will Claude see the code when I type it?**

It might. The cloud browser, which runs on Anthropic's servers and is in beta on Pro, Max, and Ultra plans, lets Claude see what you enter while you have control. One-time codes are among the things Anthropic tries to hide, along with passwords, card numbers, and card security codes.

There's a condition, though: a one-time code can be hidden only if the website has marked that input as a one-time code field. On a site that doesn't mark the field that way, the code can't be hidden from Claude. Because this comes down to how the site was built, don't rely on it.